**Q: Output styles in Claude Code got deprecated for good, didn't they? I remember a notice telling us to move to something else.**

The notice was real, but the decision was reversed. Claude Code 2.0.30 deprecated output styles, told users to review their options in `/output-style`, and named these alternatives: `--system-prompt-file`, `--system-prompt`, `--append-system-prompt`, CLAUDE.md or plugins. Claude Code 2.0.32 then un-deprecated output styles, and Anthropic's changelog says this was "based on community feedback". Work on the feature continued afterwards: 2.0.37 added a `keep-coding-instructions` option to output style frontmatter, and 2.0.41 added plugin support for sharing and installing output styles.